**Two triggers for `mcp_server_created`**

`mcp_server_created` has two connector-related triggers in the Activity Feed of Claude Enterprise's Compliance API. The first is a key approving a request through the beta Connectors API in a way that adds the connector. The second is an owner adding the connector in claude.ai. Adding it is also how an owner approves a member's request, and in that case `mcp_server_created` is normally the only activity recorded.